A public library's catalogue kiosk talks to Claude Fable 5.1 through a hand-written HTTP client, and its JSON writer leaves out anything empty. Some follow-up questions return a 400, while others lose earlier reasoning.

Both symptoms can come from how the client handles preserved thinking on the Claude API, where `thinking` blocks are replayed and checked as a chain. These habits lead to `predecessor_missing` or `predecessor_reordered`:

- a serializer that drops block types it doesn't recognize
- skipping `thinking` blocks that are empty
- filtering content on `type == "thinking"`
- a hand-rolled stream parser that loses the `signature_delta`

One variant fails differently. A writer that keeps the block but omits its empty `thinking` field gets a 400 instead. The kiosk should capture the signature from the stream, keep every block including empty ones, and write the `thinking` field even when it holds no text.